**`roles[]` values for Console and API organizations**

The `roles[]` filter of the Claude API's beta List Users endpoint, `GET /v1/organizations/users`, accepts five values when the organization is a Console or API organization: `user`, `developer`, `billing`, `admin` and `claude_code_user`. The filter keeps members whose `role` equals one of the values supplied. Claude Enterprise organizations use a different set of accepted values, which shares only `user` with this one.